**Where the blocks go, compared with where plain text goes**

Inline plain text for Claude API citations is placed in a `data` field, alongside `"type": "text"` and a `media_type`. Pre-divided blocks are placed elsewhere, in a list under a key that has the same name as the type. Side by side, the two `source` objects look like this:

```json
{ "type": "text", "media_type": "text/plain", "data": "Plain text content..." }
```

```json
{
  "type": "content",
  "content": [
    { "type": "text", "text": "First chunk" },
    { "type": "text", "text": "Second chunk" }
  ]
}
```

The second form, with `content` as both type and field name, is a custom content document.